The feedback switch in Claude Console manages whether organization members can submit thumbs up / thumbs down feedback to Anthropic. An Admin of the Console account changes it in a few steps:

1. Open the Data retention page at platform.claude.com/settings/privacy.
2. Find Usage data and feedback on that page.
3. Toggle the feedback switch on or off.

These steps apply to a Claude Console organization and are carried out by someone with the Admin role.